A logistics company on Claude Enterprise builds an internal archive of its engineers' Claude Code transcripts. The warehouse-routing team codes with Claude daily, yet none of its sessions turn up. That team runs Claude Code through Amazon Bedrock.

The archive reads from the Compliance API's session endpoints, and three kinds of Claude Code session fall outside them:

- Sessions run through a third-party cloud platform: Amazon Bedrock, Google Cloud, or Microsoft Foundry.
- Sessions authenticated with a Claude Console Developer API key.
- Claude Code cloud sessions, which run on cloud infrastructure instead of the user's machine. This group includes Claude Code cloud scheduled tasks, formerly called routines.

Cloud sessions have one exception: a session belonging to a project in the new projects experience is captured, with coverage in beta. Sessions that engineers run on their machines while signed in with their Claude Enterprise account do appear, through the local session endpoints.